**Tracing a thread back to its workflow run**

To tell whether a Managed Agents session thread was created by a workflow run, and by which one, inspect the thread object returned by the Claude API's beta sessions endpoints, for example in the Archive Session Thread response. A string value identifies the run that created the thread, whereas `null` marks every other thread. That identifier is stored in the `workflow_run_id` field.